A pharmacy-supply distributor's script routes plugin versions into three review queues and crashes when the classification comes back empty. The quick patch on the table sends those versions to the lightest queue.

A fourth, "unclassified" queue is the right fix. The Claude Enterprise Plugins API can return `reach: null` for a version stored before components were recorded, or for one whose reach could not be determined because a skill's `SKILL.md` or a command file was unreadable. `null` does not mean `contained`.

For a version with an unreadable file, the outcomes are:

- It declares an MCP server or a CLI: `remote`, despite the unreadable file.
- It is not `remote`: `null` or `privileged`. Under today's rules, `contained` never results.

Sending `null` to the light queue would therefore wave through versions that the server did not classify.